**`match` and `action`: the two fields to keep from a Claude Tag domain response**

`match` and `action` are the only parts of a retrieved Claude Tag domain entry that belong in an update. The response also holds `type`, `id`, `bundle_id`, `read_only`, `created_at`, and `updated_at`, and all of those stay out of the body. One nested field goes too: `match.condition`, which the API can't set. C# and Go call it `Match.Condition`, and Rust calls it `request_match.condition`. The Claude Tag API is in beta and restricted to Claude Enterprise organizations.